**Q: Accessibility checks for a Vue frontend: which subagent does claude-automation-recommender propose?**

It proposes ui-reviewer, the template for frontend accessibility and UX review. The claude-automation-recommender skill in Anthropic's claude-code-setup plugin recommends this subagent, a specialized Claude instance with its own context window, when it detects a React, Vue or Angular frontend. A component library in a `components/` directory is another signal, and so is a user-facing UI, meaning the project is not just an API.

The template is meant to catch accessibility issues, UX problems and responsive design gaps. Its model is sonnet, and its tools are Read, Grep and Glob, the read-only set.